**My Claude Code session is really long, and somewhere way back there was an error message I need to see again. Do I just have to scroll until I find it?**

No, you can search. Claude Code 2.1.83 (March 25, 2026) added transcript search, which works inside transcript mode:

1. Press `Ctrl+O` to enter transcript mode.
2. Press `/` to search, and enter part of the error message.
3. Press `n` or `N` to step through the matches.

Open transcript mode first, because that is where `/` was given its search role.